A progress update usually sits right before the tool call that it introduces, as a short note from Claude in its own thinking block. It can also be the last thing in an interrupted response. When a Messages API response is cut off, it can end with a progress update that says so. The text of these notes shows with the beta setting `thinking.display: "updates"`.